**How the prior authorization recommendation is calculated**

A reviewer using Anthropic's Prior Authorization Review skill (anthropics/healthcare) sees an assessment summary listing each coverage criterion's status, confidence percentage and evidence, how many required criteria were met, the overall confidence, and a recommendation with its rationale. The recommendation follows rules kept in a separate, configurable file. Before calculating anything, Claude must read that file for the current policy, evaluate in the order it sets, and apply its definitions of APPROVE, PEND and DENY. Output is a draft for human confirmation, and DENY is not recommended in default mode. The file is rubric.md, which the Intake & Assessment subskill says to read first.